Marco runs engineering at a six-person startup on a Team plan. None of the laptops have managed settings. He wonders whether the safeguard that keeps staff-installed Claude Code plugins away from company policy will still be there if someone signs in with a different account tomorrow morning.

Not necessarily. The safeguard is the built-in `sec-default` mod, and at Marco's company its seat rests on the plan alone. Within a running session the seat holds until the session ends. How a person signs in before a launch is theirs to decide, though, so a plan-only seat follows the sign-in at the next launch of Claude Code. Managed settings on the machine are what hold `sec-default` in place. If Marco wants the mod seated regardless of which login someone uses, he should put managed settings on each laptop rather than rely on the Team plan.